Effort levels shape how Claude behaves under adaptive thinking, the Claude Platform feature where it chooses whether and how long to reason on each request:

- `low`: thinks as little as possible and skips thinking where speed matters most.
- `medium`: thinks a moderate amount and can skip it on routine questions.
- `high`: thinks on most requests that gain from it, deeply on complex ones.
- `xhigh`: thinks more readily and more deeply than `high`, for long exploration.
- `max`: thinks the most readily and deeply, with only `max_tokens` limiting length.